**What the stored request and response of a flagged message contain**

The stored copy of a flagged message is not identical to the original exchange. Thinking blocks and unpublished fields are absent from both the `POST /v1/messages` body and the model's `Message`. A user's message from an Anthropic app, Claude Code for instance, has a placeholder in `system`. No response may have been stored, as when the client disconnected, and then `response` is null. Get Review Item (`GET /v1/compliance/review/items/{item_id}`, beta, Claude API) returns `request` and `response` under `details.content`, with type `create_message`.